The Checkout.com MCP, offered through the Checkout.com plugin in the Claude marketplace, has four payment tools, all prefixed with `payment-actions___`:

```
payment-actions___get_payment_actions
payment-actions___get_payment_details
payment-actions___list_entities
payment-actions___list_processing_channels
```

They sit alongside eight tools prefixed with `developer-documentation___`, for 12 tools in total. The plugin's listing states that lookups of payment details, payment history, entities and processing channels in a user's Production account are read-only.